`@deprecated` in a doc comment is how a name or an option is deprecated in the anthropic-sdk-typescript repository, according to its `CLAUDE.md` contributor guide. A deprecated option also logs a deprecation message when it's passed. The guide separately covers changes that only `tsc` notices: such a change doesn't break a running program, but it can fail a user's build. Contributors avoid it where they can and call it out in the PR where they can't.